**Q: I'm new to OAuth and I'm writing the JSON file that describes my MCP client. What's the least I have to put in it?**

That file is a Client ID Metadata Document, a JSON description of your client hosted at the HTTPS URL that serves as its client ID. SEP-991, a Model Context Protocol (MCP) proposal created 2025-07-07, says it MUST be valid JSON and include at minimum four fields:

- `client_id`: matches the document's URL exactly
- `client_name`: the human-readable name used in authorization prompts
- `redirect_uris`: an array of allowed redirect URIs
- `token_endpoint_auth_method`: "none" for public clients

SEP-991 has Final status and is kept as a historical record, so later protocol changes appear only in the current MCP specification and its changelog.